The founder of an outdoor gear brand is wary of AI vendors. He fears that adding a shopping assistant would hand the vendor a place between him and his buyers, or bring ads into the conversation.

Anthropic addresses that concern on its Claude for commerce page, which covers consumer and merchant agents that companies build in their own apps. The page says Claude is the company's "intelligence layer, not a storefront or checkout." Anthropic states that it is not interested in owning catalogs, supply chain, or the last mile. It also says there is no advertising or paid placement of Claude in any agent a company builds, and that the company's relationships stay its own. By Anthropic's account, then, the founder's catalog, checkout, and deliveries remain his, and the agent he builds with Claude works inside his app, connected to his systems.